**I'm writing up the data handling for each API call we make. Exactly which requests do the ZDR and HIPAA statuses of Claude's memory tool cover?**

They cover requests to `/v1/messages`, the Messages API endpoint, that use the `memory` tool. That is the one applicable endpoint listed for the tool's data handling.

For those requests, two statuses hold. Zero data retention (ZDR) is eligible, with restrictions applying to Covered Models. HIPAA readiness is eligible, with no extra details listed. The memory files themselves, which Claude uses to carry information between sessions, sit in client-side storage, where you control data retention.